**Q: After upgrading the TypeScript Claude Agent SDK I see several empty `result` messages with `num_turns: 0` when background tasks finish. Is this a bug?**

It is intended. Version 0.3.274 of the TypeScript Claude Agent SDK changed how queued background-task completions are handled: they share one model call. Each completion still gets its own `result` message, so the number of results matches the number of completions. All of them except the last are empty and report `num_turns: 0`.

If your code treats an empty `result` as a failure, or expects every queued completion to come with its own model reply, update it. For a group of queued completions, read the content from the final `result`.